**Signing in to inference with company accounts**

An IT lead at a logistics firm routes Claude Desktop's model requests through a gateway. She wants staff to sign in with the company login they already use, with each request carrying that person's own token.

Claude Desktop v2.7032.0 (2026-09-22) added an external identity provider option for third-party (3P) deployments on the gateway and Bedrock providers:

```json
"inferenceCredentialKind": "external-idp"
```

With this value, users sign in through the organization's OpenID Connect identity provider. She configures the provider with two shared keys, `inferenceIdpOidc` and `inferenceIdpAuthFlow`. Sign-in uses the system browser by default, or the operating system's Microsoft Entra broker. The user's token is then sent as the Bearer credential on every inference request. On Bedrock, the option also requires `inferenceBedrockBaseUrl` and a model list in `inferenceModels`.